**Does Claude Platform have one OpenTelemetry integration, or several?**

*I assumed OpenTelemetry on Claude Platform was a single switch. A colleague mentioned two kinds. Are they the same thing under different names?*

They are two separate forms. Claude Platform supports OpenTelemetry through SDK tracing and through API tracing, and the two differ in what they cover. Setup differs as well. For SDK tracing, you run an install command for your programming language and set up a tracer provider. For API tracing, you add a destination through the Admin API or the Console and select workspaces for it. Since coverage is not identical, compare what each form captures before picking one, and don't assume that a trace from one looks like a trace from the other.